**Earnings Reviewer: what the plugin is and what it contains**

Earnings Reviewer is a plugin in the Claude marketplace, listed at claude.com/marketplace/plugins/earnings-reviewer. Its listing condenses the workflow into one line: "Earnings call and filings to model update to note draft." The line names three stages. The inputs are a company's earnings call and its filings, the middle step is a revised financial model, and the output is a draft research note.

The contents appear in two groups. The first holds six skills:

- audit-xls
- earnings-analysis
- earnings-preview
- model-update
- morning-note
- xlsx-author

The second group holds a single component named earnings-reviewer, which shares the plugin's name. According to the listing, this component processes an earnings event end to end. It reads the call transcript and the filings, updates the coverage model, and drafts the post-earnings note. In equity research, a covered name is a company that an analyst follows, and the coverage model is the financial model kept for it. The earnings-reviewer component is meant to be used when a covered name reports, and its three actions match the three stages in the plugin's one-line summary.

One of the six skills concerns how a spreadsheet gets produced. The xlsx-author skill writes a .xlsx file to disk instead of driving a live Excel workbook, an approach the listing calls headless. It is intended for managed-agent sessions in which no Office app is open.